Get Current Organization, a beta endpoint of the Claude API, identifies the organization that an API key belongs to. Its full address is `https://api.anthropic.com/v1/organizations/me`, and it is called with `GET`. The request must be authenticated with the key being checked, because the endpoint reports on the organization associated with the authenticated key.

```bash
curl https://api.anthropic.com/v1/organizations/me \
    -H 'anthropic-version: 2026-10-21' \
    -H "Authorization: Bearer $ANTHROPIC_API_KEY"
```